A support team lead named Marcus is reviewing a Terraform pull request. It refers to an object tied to Claude's work in his team's Slack channel, and before approving he wants to know what that object covers.

The object is a Bundle, which the pull request reads through the `anthropic_beta_claude_tag_bundle` data source in the Anthropic Terraform provider. The documentation for that data source defines a Bundle as "A named set of access that Claude can use in a Slack channel or a Slack workspace: connectors, Plugins, repositories, credentials, and domains."

The definition gives Marcus two things. The scope is Slack, either a channel or a workspace. The contents fall into five kinds of access: connectors, Plugins, repositories, credentials and domains. The data source finds the Bundle by its `bundle_id`, an identifier that starts with `capp_`.